**Q: `evals/golden.jsonl` in the single-agent-loop-kit support-desk example has nineteen tasks, so the recorded example run was scored on all nineteen, right?**

It was not. When the example run was made on 2026-10-08, the eval for the Tamberwick Home support desk had twelve tasks, t01 to t12, and the run is scored on those twelve alone. The eval has since grown to nineteen tasks. Tasks t13 to t19 were added afterwards and played no part in that run.

The two groups do different jobs in `anthropics/single-agent-loop-kit`: t01 to t12 cover each domain of the support desk, while t13 to t19, tagged `break-check`, exist to notice a change breaking something.